**We're comparing cloud vendors for an agent project. Where is Claude Managed Agents available, and how mature is it on each?**

It is offered on four platforms:

- Claude API
- Amazon Bedrock
- Claude Platform on AWS
- Claude Models on Google Cloud (Anthropic managed)

The release status is identical across them: Managed Agents is in beta on every model on all four, so status alone won't separate the options. Behavior might, though. On Amazon Bedrock, Claude Platform on AWS, and Claude Models on Google Cloud (Anthropic managed), some features and session behavior differ from the Claude API.